Priya runs support at a small software company, and her help center is a flat pile of articles that customers struggle to browse. She wants a sensible set of top-level shelves to sort them onto.

The `/kb-article` skill, part of the customer-support plugin in Anthropic's knowledge-work-plugins GitHub repository, drafts knowledge base (KB) articles and includes guidance for this. It tells Claude to organize articles into a hierarchy "that matches how customers think." Its suggested hierarchy has five top-level categories:

```
Getting Started
Features & How-tos
Integrations
Troubleshooting
Billing & Account
```

Priya can create these five headings and file each existing article under one of them. When the skill drafts a new article, the draft carries a Category field for the product area or topic.